Working at the HTTP level with the Anthropic Python SDK starts with deciding what you need from the response. For a header such as `request-id`, or other metadata, insert `.with_raw_response` before the method, as in `client.messages.with_raw_response.create(...)`. For streaming the body under your own control, the property is `.with_streaming_response`. If the real goal is to get Claude's output as a series of events, use the SDK's separate event streaming feature instead of `.with_streaming_response`.